**I figured Whatagraph Marketing in Claude only counts spend from the ad platforms you connect, so our TV and radio budget would always be missing from totals. True?**

No. The Whatagraph Marketing plugin includes add-missing-data, which brings spend, revenue, leads or plans that live outside the connected ad platforms into Whatagraph. Its purpose is to make totals cover the whole budget. The listing names TV, radio, print, influencer, affiliate and retail media spend among the kinds it handles, so your TV and radio figures fall within its scope. It is not limited to spend either, since revenue, leads and plans from outside those platforms can be brought in too.